**Test plan: edge cases for a request builder that uses Claude prompt caching**

The builder under test produces Messages API bodies for Claude Opus 5.6 that mix two methods. Automatic caching is a top-level `cache_control` field that puts a breakpoint on the last cacheable block. An explicit breakpoint is a `cache_control` marker on a chosen content block. Run the plan on the Claude API, since Amazon Bedrock (`bedrock-runtime`) returns 400 for any top-level `cache_control`.

The baseline fixture caches the system prompt explicitly and leaves the conversation to automatic caching. `system` is an array here so that its text block can carry a marker:

```json
{
  "model": "claude-opus-5-6",
  "max_tokens": 1024,
  "cache_control": { "type": "ephemeral" },
  "system": [
    {
      "type": "text",
      "text": "You are a helpful assistant.",
      "cache_control": { "type": "ephemeral" }
    }
  ],
  "messages": [{ "role": "user", "content": "Summarize the warranty." }]
}
```

| Case | Change to the fixture | Expected result |
| --- | --- | --- |
| 1 | None | Accepted, using two of the 4 breakpoint slots. |
| 2 | Four explicit block-level breakpoints in total | 400 error, because the automatic breakpoint needs a slot and none is left. |
| 3 | Last block marked with the same TTL (lifetime) as the top level | Accepted, and automatic caching is a no-op. |
| 4 | Last block marked with a different TTL | 400 error. |
| 5 | Last block ineligible as an automatic target | The system silently walks backward to the nearest eligible block. |
| 6 | System marker removed, and no eligible block anywhere | Caching is skipped. |

Cases 5 and 6 give no signal through an error, so their checks should inspect the response's usage. The builder itself should cap explicit markers at three whenever it sets the top-level field.